To stop both MCP tool search and Claude Code's experimental beta features on a Claude Desktop on 3P deployment whose base URL sits at Amazon's or Google's own host, an administrator needs a single key. This covers Amazon Bedrock and Amazon Bedrock Mantle, including through a VPC endpoint, and Google Cloud's Agent Platform, including through a Private Service Connect name. The key is `toolSearchEnabled`, with the value `false`. The provider's Auto mode review is the exception and isn't turned off by it.